At a language-tutoring startup, the backend developer has copied a permissions file from a colleague's laptop into three AWS accounts, and the copies have begun to differ. The app calls Claude through Claude Platform on AWS, where Anthropic operates the models and AWS handles authentication and IAM-based access control. She asks whether Anthropic ships a standard permissions template.

Standard options exist, and AWS is the party that provides them. They are IAM managed policies, built for common access patterns. `AnthropicInferenceAccess` and `AnthropicReadOnlyAccess` are two of them, and the other three are `AnthropicFullAccess`, `AnthropicLimitedAccess` and `AnthropicSelfHostedEnvironmentAccess`.

Her next step is to check the actions each managed policy grants and give each principal (the IAM identity making calls) the one matching its job. For an unusual rule, such as allowing real-time inference while denying batch processing, she can write a custom policy using the `aws-external-anthropic` action namespace.